**Why the Anthropic Ruby SDK avoids model-name lists**

A list of model names stops being accurate as soon as the next model launches, and it seldom includes the way Bedrock and Vertex spell those names. For these reasons CLAUDE.md in anthropics/anthropic-sdk-ruby tells contributors not to deduce capabilities from a model ID; they should offer an explicit option, or just let the request go out. Two exact-match tables, copied to match the other SDKs, are accepted as precedent: `Client::MODEL_NONSTREAMING_TOKENS` and `Resources::Messages::MODELS_TO_WARN_WITH_THINKING_ENABLED`.